**Putting a time limit on MCP-tool approvals for scheduled tasks**

A scheduled task in Claude Desktop's Cowork or Code tab can rely on a lasting MCP-tool approval for a set number of days, after which it has to ask again. Turning off persistent tool approvals does not take this lasting choice away, but a value of `0` does. Third-party (3P) deployments gained this control on 2026-09-22 with v2.7032.0, and the key that holds the number of days is `mcpScheduledTaskApprovalLifetimeDays`.